Priya, a web developer on Windows, can't get Claude Desktop to reach her staging server. She opens Git Bash, logs in without trouble, and concludes that the server is fine and the app is broken.

Her instinct to compare is right, but the shell is wrong. To see whether an SSH connection also fails outside Claude Desktop, run `ssh` in a terminal on your own computer. On Windows that terminal should be PowerShell, because Claude Desktop doesn't use the `ssh` that comes with Git Bash or WSL.

For the command itself, she selects **View details** on the error card in Desktop. If an `ssh` command appears there, she runs that command in PowerShell. If none appears, she builds one from the host, port and key values in the connection's settings.